**Q: It looks like the Claude API beta defines configuration per action for the computer toolset, rather than only one object for everything. Have I read that correctly?**

You have. The Claude API beta Messages reference defines config override objects for individual computer toolset actions, each named after the action it applies to. `BetaComputerHoldKeyConfig` holds the overrides for `hold_key`, `BetaComputerKeyConfig` those for `key`, `BetaComputerLeftClickConfig` those for `left_click`, and `BetaComputerLeftClickDragConfig` those for `left_click_drag`. These config objects are distinct from the input objects, such as `BetaComputerKeyInput`, which fill the `input` field of a tool use block and describe one particular call.